**Smallest valid `github_repository` resource for a Claude Managed Agents session?**

Two fields are required: `type`, which must be the string `"github_repository"`, and `url`. In Python, inside the `resources` list of `client.beta.sessions.create`:

```python
resources=[
    {
        "type": "github_repository",
        "url": "https://github.com/acme/docs-site",
    },
],
```

Three more fields are optional. `authorization_token` is the GitHub token for cloning and pushing, `mount_path` picks the clone directory under `/workspace`, and `checkout` picks a branch or commit. Optional does not mean harmless to skip, though: with no token, a private repository fails to clone, and pushes from a public one fail. Managed Agents is in beta (header `managed-agents-2026-04-01`).